**What per-tool options does an `mcp_toolset` accept?**

*Also, do I prefix tool names with the server name?*

No prefix. In Claude Managed Agents (beta), an `mcp_toolset` takes a `default_config` object and a `configs` array, both applied to the tools that the Model Context Protocol (MCP) server exposes. An item in `configs` allows exactly three fields:

- `name`: the bare tool name, as the server reports it
- `enabled`
- `permission_policy`

```json
{
  "type": "mcp_toolset",
  "mcp_server_name": "github",
  "default_config": { "enabled": false },
  "configs": [{ "name": "get_issue", "enabled": true }]
}
```

Here the tool is written as `get_issue`, and the server is identified once, by `mcp_server_name` on the toolset.